**`StringEquals` and `StringNotEquals` on `aws:SourceIdentity`**

`aws:SourceIdentity` carries the source identity of a role session, and the review-only Amazon S3 Terraform file for Enterprise Frontier Safeguards (EFS) tests it with two operators. Each S3 statement of the transcripts role uses `StringEquals` with one exact value. The review role's write, read and `s3:ListBucket` statements use `StringNotEquals` and shut out only `anthropic-efs-review-removal`.

```hcl
# transcripts role, TranscriptsRemovalDeletesVersions
Condition = { StringEquals = { "aws:SourceIdentity" = "anthropic-efs-transcripts-removal" } }

# review role, ReviewReadsCasesAndResponses
Condition = { StringNotEquals = { "aws:SourceIdentity" = "anthropic-efs-review-removal" } }
```